A product manager at a conference company is weighing two ideas for Zoom: arranging four panelists on a shared stage, or adding a sponsor banner to the moderator's own video. He needs to know whether one approach serves both.

The Zoom Apps SDK Layers API has a different mode for each, as compared in the Layers API reference of the Zoom plugin's zoom-apps-sdk skill (anthropics/knowledge-work-plugins). Immersive Mode covers the entire meeting view, is seen by all participants, and can call `drawParticipant` for any participant, which suits the stage. Camera Mode affects only the user's own camera, can draw only the user themselves, and is seen by everyone on that user's feed, which suits the banner. Both modes support `drawImage` and `drawWebView`.

Each mode starts with its own `view` value:

```javascript
// Stage
await zoomSdk.runRenderingContext({ view: 'immersive', defaultCutout: 'person' });

// Banner
await zoomSdk.runRenderingContext({ view: 'camera' });
```